**Q: Claude offered to copy only the lite report builder into my eval directory after `/claude-api build-eval`. A colleague mentioned a fuller viewer. Why wasn't that on offer?**

Check whether its files are on disk. The claude-api skill's full eval report viewer is `build-report.mjs` together with its `lib/` directory, about 1 MB in total. It is an option for bundling into a committed eval directory only when those files are present, so look in `shared/evals/report/` under the skill's base directory. When they are there and you want the full viewer, copy both `build-report.mjs` and `lib/`. When they are missing, `build-report-lite.mjs` (15 KB, no dependencies) is the builder to bundle.